Skarlinski of FutureHouse explained the value of recognizing uncertainty in Anthropic's case study: "Claude is a very discerning model." Skarlinski went on: "When evidence is insufficient, it will clearly indicate this rather than hallucinating an answer, which is crucial when explaining molecular mechanisms or gene interactions." The remark names no version, though Skarlinski refers to Claude 3.7 elsewhere in the same case study.